The Resend connector in the Claude marketplace handles incoming mail as well as outgoing mail. Its listing groups the inbound features under the heading "Received Emails." There the connector, an MCP server for the Resend email platform, is described as able to list inbound emails and read them. It can also list the attachments on received emails and download those attachments.